Call briefs built on a team's own qualification framework and recent call context, plus a pipeline forecast weighted by that team's stage probabilities, come from two Claude skills: `/call-prep` and `/forecast`. They behave this way after customization, in which Claude is given a CRM connection (HubSpot or Salesforce, for instance) and a call-recording tool, is told the framework, deal stages, and competitive positioning, and is shown past proposals and outreach that worked. Both skills belong to Anthropic's pre-built Sales plugin.